**`reuse` and pushes to other files**

Adding a `reuse` key to a Claude Approvals policy file, `.claude/approvals.yml`, has an effect beyond the condition written in it. From then on, a person's approval can still count after a push that changes only files where that approval couldn't count. One example is a push confined to files whose rules name only other approvers. Check this case before depending on `reuse`, the key that governs which approvals and classifier answers outlast a push.